Three fields on Claude Platform draw on a single set of refusal category values, the labels that classify a request Claude declined:

- `refusal_stop_details.category` on `messages` in the API reference
- `trigger.category` on a `fallback` block
- `stop_details.category` on a Managed Agents idle event

A value such as `cyber` or `bio` can appear in any of them. The set isn't closed, and more values can be added.